An estimate on a moving company's backlog allots two weeks to "support our own uploaded package," on the assumption that it needs different plumbing from the Anthropic spreadsheet package already in use.

The estimate overstates the request-side work. Both packages are Agent Skills, folders of instructions, scripts, and resources, and the Messages API integrates them identically whatever their source. Each needs the code execution tool, each is an entry in the same `container` structure, and each runs in the same execution environment. They differ only in origin and management: Anthropic maintains the pre-built ones, while custom ones are uploaded through the Skills API. In Python the two sit side by side:

```python
container={
    "skills": [
        {"type": "anthropic", "skill_id": "xlsx", "version": "latest"},
        {"type": "custom", "skill_id": "skill_01AbCdEfGhIjKlMnOpQrStUv", "version": "latest"},
    ]
},
tools=[{"type": "code_execution_20250825", "name": "code_execution"}],
```